Two questions sort a product that outsiders use: do those people prompt Claude, and do they get open-ended responses? When the product doesn't work that way, the application for Enterprise Frontier Safeguards (EFS, in beta) covers it alongside internal use, and EFS setup relies on a single user profile for the whole application. When both answers are yes, the application covers internal use but leaves the product out. Anthropic's name for that second kind of product is a promptable offering.